Deciding whether to spend more on tuning a Claude-powered app requires knowing which specific levers remain. A user can act on hearing that the eval's judge could switch to `claude-sonnet-5-6`, that a `summarize` tool still has a vague description, or that `effort=medium` showed promise for latency with a prompt never re-tuned for it. Changes too large for the target belong here as well. After a flat result, an honest admission plus such ideas is worth more than an inflated small gain. `/claude-api hillclimb` reports these levers under "What you'd try next".